A PHP or Java developer who needs the keep-until time of an old Cloud KMS key or Cloud Storage bucket will not find snake_case names in the SDK. After retrieving a Google Cloud project's Enterprise Frontier Safeguards (EFS) data controls through the Claude API's beta data controls API, code in those two languages uses camelCase with a lowercase first letter. Retired keys, the API's `retired_keys`, are in `retiredKeys`; retired buckets, the API's `retired_buckets`, are in `retiredBuckets`; and the keep-until time, `expires_at`, is `expiresAt`.